Some of an Artifact version's files, or every one of them, can be missing from a ZIP archive that `GET /v1/compliance/apps/code/artifacts/{artifact_id}/content` in the Compliance API delivered with status `200`. The archive's index, `files.json`, accounts for this: what is held appears in `files`, and what was dropped appears in `omitted_files`. That accounting covers only the version's own files, so missing content that the Artifact stores elsewhere goes unreported in both lists.